Amazon Bedrock was the infrastructure on which the team behind Wonda, Wondr Health's AI coach, ran Claude. The choice followed the team's guiding principle of using proven, dependable tools chosen for production reliability, not novelty. Jason Dehler of the engineering firm Blank Metal put it this way: "In healthcare, you're not running experiments on users. You need a model you can trust to stay in bounds, respond with clinical accuracy, and escalate appropriately if something goes wrong."